**Q: Anything in the Cashfree connector for Claude about simulations or trial credits?**

There is one listed tool for each. The Cashfree connector's page on the Claude marketplace includes fetch_simulation and get_merchant_free_trial_credits among its tools. They appear in the same list as the order, payment, refund, payment link, reporting and settlement tools, such as create_order, get_refund and download_report. The listing gives only the two names. It does not explain what a simulation contains, and it does not say how many free trial credits a merchant receives or under what terms.